While tidying CI files, a site reliability engineer named Fatima finds lines in the Claude workflow that look removable: two permissions and a checkout step. She wants to know what each one does before deleting anything.

In a Claude Code GitHub Action workflow, these three parts are not boilerplate:

```yaml
permissions:
  contents: write
  pull-requests: write
  issues: write
  id-token: write
  actions: read
steps:
  - uses: actions/checkout@v6
    with:
      fetch-depth: 1
  - uses: anthropics/claude-code-action@v1
    with:
      anthropic_api_key: ${{ secrets.ANTHROPIC_API_KEY }}
```

The `id-token: write` permission is required for the Action's default GitHub App authentication. The `actions: read` permission lets Claude read CI results on pull requests, which matters when someone asks about a failing build. The `actions/checkout` step gives Claude a local copy of the repository to work in. Fatima's team uses the default authentication, asks about CI failures, and expects code changes, so she keeps all three.